A delay of 2000 ms followed by a retry is how the partner-built Zoom plugin for Claude suggests recovering when the RTMS SDK is in an invalid state while joining a Zoom RTMS media stream. The pattern appears in the plugin's RTMS lifecycle document and comes from the Arlo sample. The join call, `client.join(payload)`, runs in a try block, and its catch block schedules the retry through the start handler:

```javascript
if (error.message?.includes('Invalid status')) {
  console.warn('SDK in invalid state, waiting to retry...');

  setTimeout(() => {
    handleRTMSStarted(payload);
  }, 2000);
}
```

The retry fires only for errors whose message contains 'Invalid status'.